**Troubleshooting inputs to `pulse_compute.py` (morning-plant-pulse, Claude for Manufacturing)**

`pulse_compute.py` is the engine that reads a plant's exports and writes `pulse_model.json` for the morning-plant-pulse skill.

*An export was ignored. Where is the reason?*
In `context.files_not_used`, which names each file the engine could not place. If the plant's headers are ones the engine does not recognise, and only then, pass `--manifest` a JSON mapping:

```json
{"roles": {"<file>": "output"}, "columns": {"output": {"qty_good": "<header>"}}}
```

*Diagnosis records are not being read.*
The engine looks for YAML or JSON records in `exports/diagnoses/`. Name any other folder with `--diagnoses`.

*Why were the time zone and day start assumed?*
No profile was given, so both were assumed and listed in `context.assumptions`. Point `--profile` at a file holding the `## Plant context` block: `profile_path` from `plant_setup.py find`, or with an older profile, the memory file or a `plant-context.md` in the drop.

*Two downtime costs per hour exist. Which applies?*
The one in the `## Plant rates` file at `rates_path`, passed with `--rates`, wins over a value left in an older profile.

*The banner opens with a gap although output exists.*
A gap in `freshness` always occupies the banner's first row, and a day whose MES (manufacturing execution system) output has fewer shifts than most days counts as one. A source flagged in `future_timestamps` has its dates treated as untrusted.

*Why are some rows provisional?*
They rest on a spelling match that is "proposed, awaiting approval". Rules marked `approved` are used as they stand and never re-proposed.

*How does the lockout list handle bad dates?*
For 12/4/2026 it takes the later of 4 December and 12 April that is no later than tomorrow, so a run on 1 September 2026 reads 12 April. A closed record with an unreadable date lists the machine when it is down or its output has stopped while others run; otherwise the machine is named in `cannot_tell`.